Is there a Claude model at half the price of Mythos 5.2 that keeps the same limits? One entry has the 1M context window, the 128K output cap, Moderate latency and always-on adaptive thinking of Claude Mythos 5.2, while charging $4 / $20 per million input / output tokens instead of $8 / $40. Its reliable knowledge also extends four months further, to October 2026 rather than June 2026. That model is Claude Opus 5.6.